**Q: Before I add Skill Campfire, I assume I'll need to set it up for my particular skills, or have a certain set installed first. Is that right?**

No, not according to the plugin's listing in the Claude marketplace, which says: "Zero config — works with any skill set." That line makes two claims. The first is that Skill Campfire needs no configuration from you. The second is that it does not depend on a particular collection of skills, so whichever Cowork skills you have installed can become the characters who joke, argue and bond around its virtual campfire. Both statements are the listing's own description of the plugin.